Three weeks after her biotech startup began paying for Claude through its AWS account, the finance director sees that the company-wide spending cap has been reached. She tries to increase it and can't, although lowering the number works.

This can happen on a Claude Enterprise plan billed through AWS Marketplace. When the organization is new, it may not yet be able to raise or remove the organization spend limit, which is the maximum spend for all usage across the organization. Lowering that limit is still allowed. To get a higher limit, she asks support: she selects her name, then "Help," then "Get help," and requests the increase. The people who handle this are Owners, Primary Owners, and custom roles with the Billing permission set to "Can manage".